The recurrence flag and the supplier-caused flag are two markers on the Quality Register, the dashboard of nonconformance reports in the Claude for Manufacturing plugin. A recurrence whose previous fix did not hold is flagged on its own row. The supplier-caused marker shows on the register as a flag and nothing more, because the supplier signal stays on its own Supply Chain page, as the plugin's `command-center.md` file specifies.